A job that uploads a fresh file for every Claude Managed Agents session leaves each upload behind unless it deletes the file itself. Session garbage collection removes the copy that was made for the mount, and it does not touch the original from `client.beta.files.upload({ file })`. Keep the `id` that the upload returned, because the `file_id` on the session's mounted resource is a different value. The call that removes the original is `files.delete(uploaded.id)`.